**Why the Admin can reassign seats but not buy them**

Grace holds the Admin role at a game studio on a legacy seat-based Claude Enterprise plan. Five new programmers need Claude Code, and she can see that the studio needs more seats to cover all of them.

Enabling Claude Code starts at Organization settings > Members in the Claude Enterprise admin console. On legacy seat-based plans, that means assigning Premium seats, since Standard seats don't include Claude Code.

Two permissions are involved, and they sit with different roles:

- **Changing a member's seat type:** Admins and above.
- **Purchasing more seats:** only Owners and Primary Owners.

Grace can change seat types herself. For the purchase, she has to ask an Owner or the Primary Owner, and then she can assign Premium seats to the programmers.